**New to dependency management here. I read that minor versions "never break things." Does that hold for Anthropic's Python library?**

Not as a guarantee. The Anthropic Python SDK generally follows SemVer (semantic versioning, where release numbers read major.minor.patch), but its policy lets three categories of backward-incompatible change appear in a minor release. One covers changes limited to static types that leave runtime behavior working. Another covers library internals that are technically public yet not intended or documented for outside use. The last covers changes that aren't expected to affect the vast majority of users in practice. So run your tests and your type checker after a minor upgrade of `anthropic` before you ship it.